**What to search your server logs for**

Code running in a sandbox could have read an environment key if workers that you operate for self-hosted Claude Managed Agents use the `srt` sandboxing script. Redo the script and policy setup from the new archive's documentation first, and only then swap the key. A log file can hold such a key too, when someone supplied it to `cma-server-admin` where an ID was expected. Each one found in the logs must be replaced, and the pattern to look for is `sk-ant-oat01-...`.